**Architecture decision record: two Claude deployments in one Microsoft Foundry resource**

**Context.** Our spreadsheet assistant handles two kinds of traffic. Most requests are plain chat with an occasional web search. A smaller share uploads files through the Files API and analyzes them with code execution. In Claude in Microsoft Foundry, each deployment (a model instance called through the API) is either hosted on Azure or hosted on Anthropic, and that choice determines its features.

**Constraints.**

- A deployment hosted on Azure answers `400 Bad Request`, by design, to any request that uses code execution, Agent Skills, programmatic tool calling, or the Files API.
- Azure hosting accepts only the basic web tools, `web_search_20250305` and `web_fetch_20250910`. Later versions also produce a `400`, which puts dynamic filtering, response inclusion, and cache bypass out of reach there.
- Eight models can be hosted on Azure: `claude-opus-5-5`, `claude-opus-5`, `claude-opus-4-8`, `claude-sonnet-5-6`, `claude-sonnet-5-5`, `claude-sonnet-5`, `claude-haiku-5-5`, and `claude-haiku-4-5`. Each of them can be hosted on Anthropic too.

**Decision.** We deploy Claude Sonnet 5.6 twice under custom names created in the Foundry portal.

| Deployment name | Hosting | Traffic |
| --- | --- | --- |
| `sonnet-chat` | Azure | Chat, with `web_search_20250305` |
| `sonnet-analysis` | Anthropic | Files API and code execution |

**Consequences.** A deployment takes its model ID as its name unless another is chosen, and custom names exist to separate configurations, versions, or rate limits. Because requests identify the deployment by name, our router sends `sonnet-chat` or `sonnet-analysis` in the `model` parameter instead of `claude-sonnet-5-6`. If chat later needs dynamic filtering, that traffic moves to the deployment hosted on Anthropic.